A project coordinator named Tobias has been copied on a forty-message conversation about a delayed construction permit. The latest message makes little sense alone, and an important note from the city inspector is buried somewhere in his mailbox.

The Gmail connector from the Claude marketplace addresses both problems. Once Gmail is connected, Claude can search through a user's messages, which is how Tobias can ask it to find the inspector's note quickly. Claude can also read entire email threads, meaning the whole chain of messages and replies in one conversation, so the context it gives him about the permit comes from the full exchange. The marketplace listing describes the aim as finding important emails quickly, understanding long conversations, and staying on top of the inbox.